**How should I decide which desktop actions deserve a human check? They all look so low-level.**

Start from the applications that Claude can reach. In the computer toolset (beta, Python and TypeScript Claude SDKs), actions with real effects have no special tool. A purchase or a sent message arrives as an ordinary `left_click`, `type`, or `key` call.

Your `confirm` callable, which approves or refuses each call, receives the tool and its input. It doesn't receive the screen, so the call alone doesn't show what sits under a click's coordinates. List what is on the desktop, then ask what a click or a keystroke could do in each application. If a chat app is reachable, for example, both keyboard input and clicks could send a message, so have `confirm` ask a person about both.